**Claude Tag custom connector form: what are the fields, and why don't I see anywhere to add an extra header?**

The form has five fields. **Name** is a label for the connector, such as "Internal billing API". **Credential type** matches how the API authenticates. **Allowed websites** takes the API's host. **Path prefixes** is optional for most hosts and limits the credential to certain URL paths. **Custom headers** holds any extra headers the API requires beyond the credential itself.

The header field is probably missing because of the credential type you picked. Claude Tag shows **Custom headers** only for the Bearer credential type, so it doesn't appear when you have selected Basic, Body parameter, or any other type.